A Claude response that stops at `max_tokens` and continues in a later request leaves a gap between two calls. Under zero data retention (ZDR), that gap adds no retention, and the reason is that the application, as the client, holds the value that links the calls. This value is the resumption token of Resumable Messages, a Messages API beta on select models. Whoever holds it can't read the output inside, since the token is opaque. Retention requirements that belong to the model itself aren't lifted.